**Q: I've built a few integrations like this, and they always needed a table mapping one system's IDs to the other's. Am I right that the Linear × Claude Managed Agents bridge gets by without storing anything for routing?**

Yes, the bridge keeps no routing state of its own. When it creates the Managed Agents session, it attaches the Linear identifiers to the session as metadata:

```
metadata: {linear_session_id, linear_org_id}
```

Later, Anthropic's idle webhook arrives carrying only a session ID. The bridge retrieves that session, reads the two keys back, and knows where in Linear to reply. Because the session's `metadata` is the entire routing state, the quickstart's setup guide describes the bridge as stateless.